**Rotating a vendor key in the road trip planner quickstart**

There are two ways to rotate a vendor key in the road trip planner quickstart from anthropics/claude-quickstarts. One is changing the credential's `secret_value` through `ant beta:vaults:credentials update`. The other is starting over:

```bash
./agents/teardown.sh
./agents/setup.sh
```

The first script archives sessions plus everything in `claude-lock.json` and deletes that file. Repeating setup alone is not enough: it creates the two credentials a single time, and later runs only apply file edits to the vault, environment and both agents via `ant apply`. Live credentials, including an `injection_location` flip, are untouched by a re-run of `./agents/setup.sh`.